**Tracer providers and propagators in Java tracing of the Claude API**

An OpenTelemetry span is a record of one operation. The tracer provider is the object that produces spans and passes them to processors and exporters. A propagator writes trace context into request headers. A Java program that traces its Anthropic SDK calls through the global OpenTelemetry instance sets up both a provider and a propagator.

Timing comes first. The tracer provider has to be registered ahead of the earliest Anthropic Java SDK call that you want traced, so registration belongs before that call in the program.

The simplest provider sends every span to the console. It combines a `SimpleSpanProcessor` with a `LoggingSpanExporter`.

The propagator is easy to miss. OpenTelemetry for Java, when assembled in code, does not register one, so the setup names the W3C trace context propagator explicitly through `setPropagators`.

```java
var tracerProvider = SdkTracerProvider.builder()
    .addSpanProcessor(SimpleSpanProcessor.create(LoggingSpanExporter.create()))
    .build();

OpenTelemetrySdk.builder()
    .setTracerProvider(tracerProvider)
    .setPropagators(ContextPropagators.create(W3CTraceContextPropagator.getInstance()))
    .buildAndRegisterGlobal();

var client = AnthropicOkHttpClient.fromEnv();
// Claude API calls go here
tracerProvider.close();
```

The listing has four stages. The program builds the provider, registers it globally together with the propagator by calling `buildAndRegisterGlobal()`, creates the client with `AnthropicOkHttpClient.fromEnv()` and makes its calls, and ends with `tracerProvider.close()`.